**What `experimental-claude-tag-2026-10-21` is used with**

The value `experimental-claude-tag-2026-10-21` appears in the Claude API's example request for listing an organization's Claude Tag Bundles, where it is sent in the `anthropic-beta` header. That same request passes `2026-10-21` as its `anthropic-version`. Both headers are marked optional: the version header takes a string, and the beta header takes an array of `AnthropicBeta` values. The endpoint that accepts them is the beta method List Bundles, `GET /v1/organizations/claude_tag/bundles`.